In his own editor, Bartek leaves typing mode by tapping `j` twice. In Claude Code's vim editor mode the same reflex just puts `jj` into his prompt, and he has been thinking about a system-wide keyboard macro to fix it.

The `vimInsertModeRemaps` setting in Claude Code does this directly. It maps a two-key INSERT-mode sequence to Escape, which returns him to NORMAL mode. This `~/.claude/settings.json` turns on vim mode and adds the mapping:

```json
{
  "editorMode": "vim",
  "vimInsertModeRemaps": { "jj": "<Esc>" }
}
```

Each key in the object must be exactly two printable characters typed in sequence, and the second must follow within one second. `"<Esc>"` is the only supported target, so the setting can't map a sequence to any other action. It belongs in user settings, the `--settings` flag or managed settings, because project settings files are ignored for it.